**Keeping Claude's pull request work alive in Claude Code**

If you want Claude to keep fixing checks and answering comments on your pull request, leave the checkout and the session as they are. Switching to a different branch or changing git's settings stops the work, and so does ending the session. The same happens if plan mode is on the next time Claude checks the pull request. Running `/clear`, `/resume` or `/branch` stops it, as does starting a `/loop` with a task or a second watch. This ongoing work is the watch that `/ship` and `/steward` start.